**Brief for a rebrand: updating a live Linked billing app**

*Situation.* The design team has a new logo, and engineering wants to move the app's homepage to the new brand's domain on the same day. The app uses Linked billing, the Claude Platform OAuth beta feature through which customers link their organizations to an app that bills them. Our organization is on invoiced billing: Anthropic invoices our API usage and we hold no prepaid credit purchases. Everything below depends on that, and because the feature is in beta, the behavior can change.

*How each edit gets stored in the Claude Console.*

1. **Logo.** The upload is itself the save. Removing the old logo is also a save. There is no later button to press and no "are you sure" step, so check the file before choosing it.
2. **Homepage.** Type the new address and click **Save changes**. That click stores the edit, again with no prompt to confirm.

*What won't happen afterward.* The Console won't ask us to prove the new domain. Anthropic won't review the logo or the homepage, just as it didn't review the app when we first published it. No review period needs to go into the launch calendar.

*What that asks of us.* Since neither the Console nor Anthropic adds a second look, we supply our own:

- Have a second person approve the final logo file before the upload.
- Don't upload drafts to the live app to see how they look.
- Keep a copy of the current logo and homepage address so that a mistake can be corrected with another edit.
- Proofread the homepage address before clicking **Save changes**.